Two engineers at a software company disagree over lunch. One has installed Anthropic's security add-on for Claude Code and assumes that it scans with the same model as the web app. The other is not so sure.

The skeptical engineer is right. Anthropic offers Claude Security in two forms, and they differ in which model does the scanning. Scans powered by Claude Mythos 5.1 are only available in the Claude Security app on Claude.ai. The Claude Security plugin for Claude Code, which is in beta, only uses the models available in the user's Claude Code account.

So the choice depends on the goal. A team that specifically wants Claude Mythos 5.1 to scan its code has to use the app on Claude.ai, whereas the plugin scans inside Claude Code with whatever models the account already offers.